The output `Aborted — the command was not run.` means a `headersHelper` prompt was declined or couldn't be confirmed without a TTY. The shorter `Aborted.` means a command-source prompt was declined. Both come from `claude plugin install` in Claude Code, and both carry exit code `1`. Reinstalling a plugin that is already present at the same scope is not treated as a failure: the exit code is `0`, and the message looks like this:

```
Plugin "formatter@my-marketplace" is already installed (scope: project)
```